**Stated fetches and implied fetches: a lesson on parallel tool use with Claude Fable 5.1**

A tool call is a request from the model asking the client to run something, such as reading a file. Two calls are independent when neither needs the other's result, and independent calls can share one response.

Consider two requests to an agent built on the Claude API. The first says, "Summarize pyproject.toml and README.md." Both files are named, and Claude Fable 5.1 usually responds to a request like this by issuing the reads in parallel. The second says, "Work out why the build fails." No files are listed, so the next steps have to be inferred from the task. In coding and computer-use loops of this kind, including custom coding agents and bash-and-editor harnesses, Claude Fable 5.1 might send such independent calls one per turn.

Answer quality is the same either way. The difference is overhead: each additional turn uses tokens, a round trip and wall-clock time.

One sentence placed at the end of the current request addresses the pattern:

```text
First privately list what you need next; then request every item that doesn't depend on another's result in this one response.
```

Where the sentence goes depends on whether the application uses a beta. With the beta header `mid-conversation-system-clear-at-2026-08-21`, it is sent as a turn-scoped system message, meaning a `role: "system"` entry in `messages` with `clear_at: "next_user_message"`, positioned after the user message that holds the tool results. An application that does not send that header puts the sentence inside the same user message as the results, in a text block that follows the `tool_result` blocks.